**"Claude Code has no sandbox for that operating system." Seeing this over SSH. What do I need to install?**

The fix is a different host rather than an installation. In a Claude Desktop SSH remote session, the full message says that your organization's sandbox isn't running on the host and that Claude Code has no sandbox for that operating system. The matching `reason` that your collector receives is `unsupported`. It appears, for example, when the remote host runs Windows. Connect to a macOS or Linux host instead. Claude Desktop 2.26454.0 or later runs this check, and when the sandbox isn't confirmed, a session that continues can run shell commands outside it.